At a regional airline, Leila's booking server rejects any departure date in the past. It currently fails the whole request with a generic code, which tells the AI assistant nothing about what to change.

The Model Context Protocol (MCP), specification version 2026-07-28, has a mechanism for this case: the tool execution error. It covers API failures, input validation errors such as a date in the wrong format or a value out of range, and business logic errors. The server reports it inside the tool result with `isError: true`. The text carries actionable feedback that a language model can use to self-correct and retry with adjusted parameters:

```json
{
  "jsonrpc": "2.0",
  "id": 4,
  "result": {
    "resultType": "complete",
    "content": [
      {
        "type": "text",
        "text": "Invalid departure date: must be in the future. Current date is 08/08/2025."
      }
    ],
    "isError": true
  }
}
```

Standard JSON-RPC errors remain the format for protocol errors such as an unknown tool.